# Choosing a Reporting Tool in Windsor.ai for Social Ads

Windsor.ai for Social Ads, a plugin for Claude, offers commands, skills and agents for examining paid social advertising. The right one depends on the question being asked and on how many accounts are involved.

**If you want a performance report on all campaigns,** use `/campaign-report`. It covers every paid social account that has been connected.

**If you want to weigh one platform against another,** use `/compare-channels`. It breaks out spend, conversions, cost per conversion and ROAS (return on ad spend) by social ad platform, comparing this period with the one before.

**If the concern is the monthly budget,** use `/pacing`. For each connected account, client or brand, it sets month-to-date ad spend against budget and shows which ones are projected to spend too much or too little.

**If you need a ranking, a comparison or a trend,** the `social-ads-insights` skill fits. It reports, ranks, compares and trends performance across Meta Ads, TikTok Ads, LinkedIn Ads, Pinterest Ads and Snapchat Ads, drawing on metrics such as spend, impressions, reach, frequency, clicks and CTR (click-through rate).

**If the job takes several steps and concerns a single business or client,** choose the `social-ads-analyst` agent, a paid social analyst built for multi-step performance work at that scope.

**If the same review must run over many accounts at once,** choose the `portfolio-analyst` agent. It suits an agency checking every client, or one business checking every brand, site, location or market, and it returns one row per client or brand with flags.